The `zoom-rtms` skill, in the partner-built Zoom plugin at anthropics/knowledge-work-plugins, tells Claude to treat Zoom Realtime Media Streams (RTMS) as a backend service for receiving and processing media streams. It gives the backend three jobs: ingest audio, video, screen share, chat and transcript; run AI or analytics; and persist or forward the data. The skill also states the warning directly: "Do not model RTMS as a frontend-only SDK."